A pest-control company's technician app lets field staff ask Claude about product labels, such as dilution ratios and re-entry times. Most answers match the label, but some contain a confident number that the label never gave. The developer, who calls the Claude API from the app's backend, wants fewer of these hallucinations, meaning invented details presented as fact.

Three approaches minimize hallucinations in Claude's outputs, and they can be combined. The first is allowing uncertainty, so that Claude can say the label doesn't give a ratio when it doesn't. The second is grounding responses in direct quotes, so that an answer about re-entry time rests on the label's exact wording. The third is verifying claims with citations, so that each stated figure can be traced to a passage and checked. The developer applies all three: permission to be unsure, quotes as the basis, and citations as the check.